Most of a grant writer's day goes into long text documents. Her colleagues in finance already have Anthropic's assistant inside their spreadsheets and slides, and she wonders whether anything comparable exists for her word processor.

The answer is Claude for Word. Anthropic added an update, dated April 10, 2026, to its article "Advancing Claude for Excel and PowerPoint," which reads: "Claude for Word beta now available on Team and Enterprise plans."

Two conditions in that line matter to her. The product was a beta release as of that date, and the plans named were Team and Enterprise. Her first step is to find out which Claude plan her organization holds. If it is a Team or Enterprise plan, the April 10, 2026 update covers her organization.